**`remote`, `privileged`, `contained`**

`reach` condenses into a single value how far a plugin version extends on members' machines and beyond them. The Claude Enterprise Plugins API uses three classifications:

* `remote`: the version declares an MCP server, a CLI, or something that counts as one, regardless of its other declarations.
* `privileged`: the version is not `remote`, and it meets at least one privileged condition, such as declaring a hook, or the server could not rule one out.
* `contained`: neither of the above applies. The typical case holds only skills, commands, and agents, with no file that meets a privileged condition.